**One key for the whole office**

An architecture firm subscribes to a materials-pricing service that hands out a single API key and has no individual logins. Marek, an Owner of the firm's Claude Team organization, wants all the designers to query prices from Claude without passing the key around.

The service's remote MCP server can be added as a custom connector with the `static_headers` authentication type. Claude then sends a fixed credential, either an API key or a bearer token, as a request header on every call. Custom connectors can use it on Free, Pro, Max, Ultra, Team and Enterprise plans.

The person who adds the connector enters the credential once. On Team and Enterprise plans an Owner adds the connector and enters the credential for everyone in the organization, so Marek does it, and every designer's requests carry that same key.